Two features of a museum's audio-guide tool need an agent. In one, a curator uploads notes and presses "Write script," so the task is known up front. In the other, the curator opens a panel and decides later what to ask. The developer wonders whether both can use one mechanism.

Both fit Claude Managed Agents, which is in beta. A session (an agent instance within an environment) is a state machine that tracks progress, and events drive the actual execution. The first task can reach it by two routes.

For "Write script," the first event goes in the create request's `initial_events` array, which supports `user.message` and `user.define_outcome` events, up to 50. A non-empty list creates the session directly in the `running` status. For the open panel, the tool creates the session first and sends a user event when the curator finally asks for something.